# How to upgrade the Anthropic Ruby SDK from 1.78.0 to 2.3.0

An application pinned to version 1.78.0 of anthropic-sdk-ruby passes several behavior changes on its way to 2.3.0. Check them in release order.

**1. Decide whether you want tracing.** Release 1.79.0 (2026-10-14) brought native OpenTelemetry support. When the application has registered a global tracer provider, the upgraded SDK creates spans through it, and those spans are exported with the rest of the application's traces. Outgoing requests also get trace context headers from the global propagator. To opt out, give the client `open_telemetry: false`, or set an environment variable:

```sh
export ANTHROPIC_OPEN_TELEMETRY=false
```

**2. Review stream handling.** With 1.81.0 (2026-10-20), the client started yielding server-sent events whose event names it does not recognize. A loop over a stream should therefore cope with an event name that it was not written for. That release also put `data_refreshed_at` and `has_more` on analytics report pages.

**3. Retest Google Cloud calls.** Also in 1.81.0, the Google Cloud client moved to the v1 endpoints and gained the organization endpoint. Version 2.3.0 (2026-10-23) then added user profiles to that client and sent them to the organization endpoint. Before that release, `user_profiles` calls on the Google Cloud client raised `NotImplementedError`, so code that rescued that exception needs another look.

**4. Plan for the major version.** Version 2.0.0 (2026-10-21) added support for the new API version 2026-10-21, and this was marked as a breaking change. Run the full test suite at this step. The release also extended list spend limits with a `workspace_id` filter and the `usage_tier` scope type.